**Q: I've run stand-ups for years and never cancel them, since the daily habit is the point. Does Anthropic's product-management plugin back me up?**

It doesn't. The plugin's stakeholder-update skill says to cancel the stand-up if there is nothing to sync on, out of respect for people's time. Its other facilitation tips for the stand-up (the short daily meeting where each person reports progress, next work and blockers) are about keeping it tight and useful. Hold it to 15 minutes, and take any discussions that emerge offline. Focus on blockers, which the skill calls the highest-value part of standup. Track those blockers and follow up on their resolution.